`content_scan.reason`, a plugin field in Anthropic's API, became an enum in version 2.20.0 (2026-12-14) of Anthropic's `ant` CLI. Its values moved from kebab-case, with hyphens, to snake_case, with underscores, so `credential-exposure` became `credential_exposure`. Code that compares against the old strings stops matching and raises no error. In this Python comparison, `reason` holds the field's value:

```python
reason == "credential-exposure"   # old value, no longer matches
reason == "credential_exposure"   # value since 2.20.0
```